**Years ago someone added a fallback to our client: on a 400, drop the thinking blocks and retry. It works and nobody sees errors. Leave it?**

Put it on your audit list. When reviewing a harness for preserved thinking, the Claude API check on models such as Claude Opus 5.5 and later that binds each `thinking` block to the conversation that produced it, a retry that strips thinking without recording that it did so is one of the hidden edits to look for.

A request with no replayed thinking blocks has nothing to check, so its success proves nothing about preserved thinking. The number that matters is how many conversations keep their reasoning, not how many requests pass. Find the retry path and check whether it records the stripping.